**Briefing: the Risotto plugin for Claude**

Risotto is offered as a plugin in the Claude marketplace, at claude.com/marketplace/plugins/risotto. Its listing sums up the purpose in one line: "Run Risotto tools and search tickets and knowledge." An "Add to Claude" link on the page is the entry point for adding it.

*What it reaches.* According to the listing, a user working inside an AI workflow can do four kinds of things through the plugin: browse tickets, search their knowledge base, look up users, and run runbooks and automation tools. All of this happens directly from that workflow.

*What it acts on.* The plugin is not limited to reading. The listing says that users can resolve requests, escalate them and comment on them without leaving their client. It describes the result as making Risotto "a native part of how your agents triage and act on requests."

*Controls.* Two safeguards are named in the listing as built in: scoped permissions and full audit logging. These are the listing's own claims about the plugin.

*Automation.* A pair of the plugin's tools covers Risotto's automation tools. `list_tools` lists them, and `execute_tool` runs one. The word "tool" therefore has two senses here: the tools that the plugin gives to Claude, and the Risotto automation tools that those two plugin tools list and execute.